A user who doesn't want the skills or plugins enabled on their claude.ai account to appear in Claude Code terminal sessions can opt out by changing a value to `false`. For skills, the setting to change is `syncClaudeAiSkills`. For plugins, it is `syncClaudeAiPlugins`. These are the opt-out settings that Anthropic's changelog names for the feature that syncs claude.ai skills and plugins to Claude Code sessions signed in with the same account.